**When waiting for Claude Tag won't restart the task**

Rosa, a recruiter, has seen Claude recover from server errors in Slack by itself, so she leaves a stalled task alone. An hour later nothing has moved. Rereading the message, she finds a different ending this time: "and stopped after retrying. Mention me to continue."

Claude Tag, the Claude app mentioned as `@Claude` in Slack, ends its "I hit repeated API server errors" message that way in two cases. Either the automatic retries, which run up to three times, have run out, or the session isn't a thread session. This version of the message promises no further automatic retry.

To resume, Rosa mentions `@Claude` in the same thread. The work isn't lost. The ending of the message tells her which case applies: "I'll retry automatically" means wait, and "Mention me to continue" means she has to act.